A request that configures which tool calls a Claude Managed Agents agent may run is using a beta feature, and no supported model is exempt from that beta status. Claude Platform gates such early features, along with new model capabilities, behind beta headers until they become part of the standard API. For permission policies, which cover the agent toolset, MCP toolsets and custom tools, the header to send is `managed-agents-2026-04-01`.